**We use vault environment variable credentials with cloud Managed Agents. Will they carry over to a self-hosted sandbox?**

Not yet. A vault `environment_variable` credential works in a Claude Managed Agents `cloud` environment because Anthropic manages the container's egress and substitutes the secret at that point, as traffic leaves. In a `self_hosted` environment the sandbox's outbound network belongs to you, which leaves Anthropic no place to perform the substitution. That credential type is therefore not yet supported there. Two options remain for authenticated calls from a self-hosted agent: use MCP credentials, or write a host-side custom tool that makes the call.